A pull request for a freight-invoice classifier adds `aws_region="us-east-1"` to every client that calls Claude through Amazon Bedrock, with the comment "needed for the upgrade." The project is moving to the `anthropic` Python SDK 1.x, where `AnthropicBedrock()` and `AsyncAnthropicBedrock()` raise `ValueError` if no region is configured.

The reviewer should reject the blanket edit and look at each construction that lacks `aws_region=`. If the deployment demonstrably provides a region through env files, Dockerfiles, deployment manifests or AWS profile config, that call needs no change, and a hardcoded argument would override the configured value because `aws_region=` is resolved first. If no region is provided, the call needs `aws_region=` or `AWS_REGION`. When it is unclear, the call site is flagged for the deployment's owner instead of being given a guessed region. Hardcoding `"us-east-1"` is right only once someone confirms that this implicit 0.x default was the region actually in use.